A caterer usually likes her reports as web pages, but today she needs one she can edit in Word. She does not want to change her settings permanently.

In Anthropic's small-business plugin, the standing choice lives in the `Output preference` line of the `## Business context` block, the stored business profile. It is captured during `smb-onboard`, the onboarding skill, and it overrides the default output format. The line takes six values:

- `visual artifacts`, the default, which also applies when the line is absent
- `docx`
- `md`
- `notion`
- `canva`
- `best for skill`

She does not need to touch that line. A one-off request such as "give me this as a Word doc" always wins over the stored preference, for that run only. On the next run, the stored preference applies again.